A robotics company wants Claude to run its firmware build scripts autonomously. The engineer has settled on the prompt and tools but is stuck on a different question: which machine do the commands actually execute on, and where does that get specified?

In Claude Managed Agents (beta), the answer is the environment, which is the configuration for where sessions run. A session is a running agent instance performing a task. There are two options for an environment: an Anthropic-managed cloud sandbox, or a self-hosted sandbox on your own infrastructure.

The environment is a separate concept from the agent, which defines the model, system prompt, tools, MCP servers and skills. The engineer creates the agent, creates an environment with whichever sandbox type suits the builds, and then launches a session that references both the agent and the environment configuration.